`DG_KEY` and `AUDIO_FILE_URL` are the two variables to fill in for the transcription step of the Claude Cookbook's Deepgram prerecorded-audio notebook (Python, published April 10, 2024). `DG_KEY` holds a personal API key for Deepgram, the speech-to-text service, so a Deepgram account is required. `AUDIO_FILE_URL` holds the URL of the audio file to transcribe, which must be hosted on a server.

```python
# Deepgram API key
DG_KEY = "🔑🔑🔑 Your API Key here! 🔑🔑🔑"
# URL of the audio file
AUDIO_FILE_URL = "https://static.deepgram.com/examples/nasa-spacewalk-interview.wav"
```